# The AngelList Plugin for Claude

AngelList offers a plugin for fund managers in the Claude marketplace, at claude.com/marketplace/plugins/angellist. Its tagline is "Turn your fund into something you can talk to." The plugin is built on AngelList MCP, which makes a fund's records on AngelList available through prompts.

## Access

A fund manager authenticates once. After that single sign-in, the manager can query capital accounts, distributions and documents across every vehicle of the fund by writing a prompt. In the listing's words, AngelList MCP "puts your entire fund at the other end of a prompt."

## Freshness of the data

AngelList's listing says that the financials behind these queries refresh daily instead of once a quarter. It links that schedule to investment decisions, which it says get made on current numbers.

## Scope

The breadth of what can be asked follows from what AngelList already does for a fund. The listing describes AngelList as the system of record that a fund already runs on, and it claims that AngelList runs more of a fund's operations than any other platform. Six areas are named:

- formation
- banking
- capital calls
- distributions
- taxes
- reporting

According to the listing, AngelList MCP makes all of this queryable from wherever the user works. The comparison with other platforms and the daily refresh are both AngelList's own statements about its product.